**Connector permissions in Claude Enterprise custom roles**

Connector permissions are the part of a Claude Enterprise custom role that controls which connectors a group of members can access. They cover only connectors that an Owner or Primary Owner has already added under Organization settings > Connectors and connected with admin credentials. Any connector that the organization plans to govern through roles should therefore be added there before the roles are configured.